The owner of an Enterprise organization at an engineering firm wonders why new Cowork tasks in the desktop app still begin by asking for approval, even though the relevant setting shows as on.

The setting is **Start new tasks in "Automatically approve" mode**, in **Organization settings > Capabilities**. It controls whether new chats and tasks can begin in the mode where Claude keeps working without pausing at each step. It stays on unless an owner turns it off or the companion setting, **Allow "Automatically approve" mode**, is off. Enterprise plans carry an exception that explains what she sees: new tasks outside the Cowork side panel in Chrome still start in **Manually approve**. Her engineers can switch modes within any session if they want fewer prompts.